**Q: So the runs are done and there's a folder full of results under `.claude/hillclimb/`. How does that turn into something my team can read? Do I template a page myself?**

Don't hand-roll an HTML index. The deliverable of a Claude API skill eval is a report produced by one of two builders in the skill's `shared/evals/report/` directory: `build-report.mjs`, the full viewer, and `build-report-lite.mjs`, which makes a single static `report.html`. Both read the same flow directory, `.claude/hillclimb/<flow>/`, and both write `trajectory/scores.tsv`, so your runner's output is the same whichever one is used. The choice depends on what is on disk: the full builder runs if it is present in the extracted skill directory, and the lite one runs otherwise.